What a user is permitted to do inside the Productive app is also the limit on what Claude does for that user through chat, and the data involved is the user's live workspace data. Both points come from the Claude marketplace listing for the Productive connector, which links Claude to the Productive agency management platform.